A creative director at a small advertising studio wants one AI agent to pitch campaign concepts and another to judge whether they are strong enough. Before building it, he asks whether the judging agent can be trusted on work this subjective. Anthropic's April 2026 article on multi-agent coordination patterns gives reason for caution. The setup he describes is generator-verifier: a generator produces output, and a verifier accepts it or rejects it with feedback. The pattern assumes that generation and verification are separable skills. If evaluating a creative approach is as hard as generating one, Anthropic says, the verifier may not reliably catch problems. Anthropic recommends the pattern where evaluation criteria can be made explicit, so the director's first question is whether he can write down what a strong concept must satisfy.